`references/briefing-guide.md` is the reference file listed by the weekly-prep-brief skill in the Common Room plugin. It holds guidelines for structuring briefings, the prioritization logic, and directions for handling edge cases. The edge cases named as examples are cancelled meetings and new accounts with no data. The skill that it supports generates a briefing for a rep's external calls in the next 7 days.